**Worked example: asking Claude for a dashboard with the Plotly Cloud plugin**

Suppose an analyst wants a dashboard of monthly sales by region and is using Plotly Cloud, a Claude marketplace plugin for building Plotly Dash apps (interactive data apps) and deploying them to Plotly Cloud from a conversation.

**The analyst's part.** The analyst describes the app in the chat, for instance: "Build a dashboard that shows monthly sales by region." Describing the wanted dashboard or data app is the step that the plugin's listing assigns to the user.

**Claude's part.** According to the listing, Claude then writes the app's code and deploys it to Plotly Cloud. The plugin gives Claude nine tools. Three of them, `authenticate`, `create_app` and `publish_app`, have names that point to this early stage of work.

**The result.** The listing says that Claude returns a live URL, and that the user can open and share it in seconds. The analyst would open the link to see the sales dashboard and could pass the link to a colleague.

**Afterward.** The other six tools have names that concern apps that already exist. Four are named for looking things up: `list_apps`, `get_app_status`, `get_app_logs` and `get_app_thumbnail`. The remaining two are `stop_app` and `delete_app`. Going by those names, later questions from the analyst about the sales dashboard's status or logs, or a request to stop or remove it, each have a matching tool.